Office Agent use in Excel can be compared with use in Word, Outlook or PowerPoint because List User Activity reports each Office product separately. The endpoint, `GET /v1/organizations/analytics/users` in the Claude API, is limited to Claude Enterprise plans and `read:analytics` keys. All four products share one type, `AnalyticsOfficeProductMetrics`, so the same parsing logic handles them. They appear in the response as `office_metrics.word`, `office_metrics.powerpoint`, `office_metrics.outlook` and `office_metrics.excel`.